`list` on Claude Managed Agents memory stores accepts three filters: `include_archived`, `created_at_gte` and `created_at_lte`. The first concerns archived stores, and the other two set lower and upper bounds on creation time. Alongside `list`, stores support `retrieve`, `update`, `delete` and `archive`. Memory stores are a public beta feature holding text documents that persist across sessions, and in the Python SDK these operations sit under `client.beta.memory_stores`.